Ask first and set up afterward: that is the order for a company that is unsure how far its approval from Anthropic reaches. The question goes to the company's Anthropic account team or, when there is none, to the sales team at https://claude.com/contact-sales. The doubt arises when end users can send Claude open-ended prompts and receive open-ended output, which makes the offering promptable. Being approved to offer Enterprise Frontier Safeguards (EFS) to customers, a beta feature, doesn't mean that every such company can offer it for a promptable offering.